**Substantial similarity by circuit**

Substantial similarity, as described in the copyright mode of the ip-legal infringement-triage skill (anthropics/claude-for-legal), is tested differently from one US circuit to another. The Second Circuit uses the ordinary-observer test. The Ninth Circuit uses the extrinsic / intrinsic test under *Krofft* and *Swirsky*. The Fourth, Seventh and Eleventh Circuits have their own variations. The skill tells Claude to apply the relevant circuit's test and to flag which test applies.